`ANTHROPIC_GOOGLE_CLOUD_PROJECT`, `ANTHROPIC_GOOGLE_CLOUD_WORKSPACE_ID` and `ANTHROPIC_GOOGLE_CLOUD_LOCATION` all take precedence over the Claude Platform on AWS settings in the Anthropic CLI (`ant` 1.42.0 or later). So do Workload Identity Federation variables, `ANTHROPIC_API_KEY`, `ANTHROPIC_AUTH_TOKEN`, `ANTHROPIC_PROFILE` and the `--profile` flag. To use AWS, unset each of those variables and leave the flag out. Afterwards, run `ant auth status` and check that AWS is the active credential.